The Common Room plugin's contact-research skill sets a rule for what happens after a former champion moves to a new company. If that company is already a customer or has an open opportunity, Claude is to tell the company's owner rather than offer outreach. In any other case, and only if the move is worth acting on, Claude offers outreach through the compose-outreach skill or enrollment through the contact-actions skill.